**The 2x productivity figure at AirOps comes from asking employees, correct?**

Correct. AirOps polled its team on Claude's impact after org-wide adoption of Claude Enterprise and Claude Code, and the consensus was a 2x increase in productivity. Individual savings ranged from 20 to 40 hours per week. Anthropic's case study includes two specific responses. One team member reported completing two weeks of work in one week. Another described spending 15 to 20 hours per week in Claude Enterprise alone, plus 40 hours weekly in Claude Code. All of these numbers are self-reported by AirOps staff.